A 41% average drop in time spent on pull requests is what developers at one data integration company reported in internal surveys. The company is Matillion, and the tool behind the reported reduction is Claude Code, which eighty percent of Matillion's developers had taken up. Anthropic published both numbers in its customer case study of Matillion.